**Why doesn't the `diagnostics` field on a Claude Messages API response simply say "hit" or "miss"? It feels like half an answer.**

It's answering a different question. Cache diagnostics compares the structure of this request with an earlier one, so `diagnostics` tells you whether the request changed. Whether the prompt cache hit is reported by `usage.cache_read_input_tokens`, the count of input tokens read from cache. The comparison is independent of the hit, and reading both together tells you where to look.

Pair them only when two conditions hold. The turn passed a real `previous_message_id` rather than `null`, and the comparison finished. That excludes first turns, `cache_miss_reason: null` (still pending), and the types `previous_message_not_found` and `unavailable`, where no comparison was produced.